"Not eligible for HIPAA" can describe a single capability or an entire product. For Claude's beta feature that runs agents in per-session Linux containers, it describes the entire product, since all sub-features are covered. Picking one part of the feature over another leaves the answer unchanged, and that includes the cloud sandbox configured by an environment of `type: cloud`. The feature under this status is Claude Managed Agents.